Amateur sports clubs use a match-report generator, and its developer has one loop that fetches every club in turn. The loop powers both a single club's settings page and a staff overview of clubs that Anthropic has limited, and it is wasteful for each.

Every club has a Claude Platform user profile, and the API offers a separate check for each need. An enforcement action is a restriction or ban that Anthropic places on a profile. For the settings page, retrieve the one profile with `GET /v1/user_profiles/{id}` and read `enforcement_status`. For the overview, list user profiles with both filter values to get every profile that has an open action:

```
enforcement_status[]=restricted
enforcement_status[]=banned
```

Keep requesting pages until `next_page` is `null`. On Claude Platform on AWS, the enforcement fields don't always report actions.